**`hosting/.env` in the Agent SDK hosting notebook**

`hosting/.env` holds the configuration for the Claude Cookbook's Python Claude Agent SDK hosting notebook (May 22, 2026). The file is gitignored, is created by copying `hosting/.env.example`, and is where `ANTHROPIC_API_KEY` goes.

```bash
test -f hosting/.env || cp hosting/.env.example hosting/.env
```

The hosting layer defaults to `claude-sonnet-4-6` so test requests stay cheap. Adding `MODEL=claude-opus-4-6` to the file matches the original research agent's configuration exactly.